Enrolling a trusted device concerns the person's account, not one of the organizations the person belongs to. The Compliance API Activity Feed logs such events only when the member's email domain has been verified by the parent organization. Older entries for members on other domains can still be present, since the feed could record them up to about 17:00 UTC on November 13, 2026, and it keeps them. These are the activities that belong to an account, and they carry a `null` value in `organization_id`.